To judge whether a Git host's tokens will work with a self-hosted Claude Managed Agents server, check how the host lets a token be presented. It has to take the token in the password position of HTTP Basic authentication. The username that goes with the token is a specific string, and the host must accept it: `x-access-token`.